**Q: How does `geometry_path` on a claude-for-manufacturing intake line affect the price, especially if it's `A` or isn't there at all?**

`geometry_path` is a per-line field on the intake form that `customer-inquiry-intake` passes to `quote-build`, and the plugin's intake form contract (version 7) covers both cases.

When it is `A`, no design step runs. Any price on that line is a ROM, never a firm quote, and the customer quote says so.

When it is absent, as on a version 5 form, `rfq-to-quote` classifies the line itself before the design step. It works from `source_documents`, the list of every file in the RFQ package, and states that it did the classification.